The Adobe Experience Manager plugin for Claude handles four operations on pages and content fragments in AEM (Adobe Experience Manager): creating, editing, searching and publishing. According to its Claude marketplace listing, a user carries out these operations by describing what is needed, "instead of navigating the user interface." The description given to Claude takes the place of moving through AEM's own screens.